For learning how to embed Zoom meetings in an Android app, the partner-built Zoom plugin for Claude offers a nine-file reading sequence. It opens with `android.md`, continues to the lifecycle workflow and then the architecture concepts, and moves on to an example of the join/start pattern and a set of high-level scenarios. Three references follow: the Android reference map, environment variables, and versioning and compatibility. Common troubleshooting issues come last, in `troubleshooting/common-issues.md`. The sequence belongs to the `zoom-meeting-sdk-android` skill in Anthropic's `anthropics/knowledge-work-plugins` repository.